**Can I have Claude in Slack cross-post something to a different channel?**

Yes, to other public channels that Claude is a member of, depending on where you ask. For example, telling Claude Tag "post a summary of this thread in #announcements" from a public channel creates a new top-level message in `#announcements`.

| Where you ask | Post, reply, or react in the other channel |
| :- | :- |
| Public channel | Yes |
| Private channel | No |
| Group DM | No |
| One-to-one DM with Claude | New top-level posts only, each after you select **Approve and post** |

The target must be in the same Slack workspace, and Slack Connect channels and channels shared across workspaces are excluded.